**Detaching a resource from a Managed Agents session made me build a `ResourceDeleteParams`. Will removing the session itself need a params builder too? Java SDK.**

No builder is needed for that. Pass the session's ID to `delete` on the sessions service in the beta namespace:

```java
client.beta().sessions().delete(session.id());
```

In this line, `session` is the object returned by `client.beta().sessions().create(...)`. Take care to pick the right service, because environments have a method of the same name: `client.beta().environments().delete(environment.id())` removes an environment, and works only if no sessions reference that environment.